A member ID and a timestamp, joined by an underscore, are what label a prior authorization request in Anthropic's prior-auth skill for Claude Code, published in the anthropics/healthcare GitHub repository. The member ID is the insurance ID gathered during intake. The skill calls the combined string the request ID and builds it with the pattern `request_id = f"{member_id}_{timestamp}"`.